Halfway through a refactor, a mobile developer sees Claude Code behave oddly and wants Anthropic to know. Until now he has been pasting such moments into a notes file that nobody else reads.

Claude Code has a command for sending feedback to Anthropic:

```
/feedback
```

Sending it is his choice, and Anthropic may use what he submits to improve its products and services. He should know how long a shared transcript is kept: transcripts shared through `/feedback` are retained for 5 years. The `/bug` and `/share` commands report through the same path as `/feedback`, so transcripts shared with either of them carry the same 5-year retention. Picking `/bug` or `/share` instead does not shorten that period.